**After an error from our gateway, `/advisor` went away in Claude Code. Is it gone for good? A colleague noticed the effort setting vanish from requests too.**

Both last only until Claude Code exits, but their scope differs. When the upstream behind your LLM gateway rejects the advisor tool type or the advisor's `anthropic-beta` value, Claude Code leaves it out of all requests to the same base URL, and `/advisor` is unavailable for that time.

Effort is tracked per model. When the upstream rejects the `output_config.effort` field or its `anthropic-beta` value, Claude Code omits them from requests for that same model. In both cases the omission ends when Claude Code exits.